**Q: Only one of our models goes to Amazon Bedrock behind the Claude apps gateway. Surely Claude Desktop can tell and handle web search per model?**

It can't. Claude Desktop has no view of which upstream provider the Claude apps gateway routes a request to, and Amazon Bedrock has no native Web Search. If the gateway uses Bedrock for any model, even a single one, configure Claude Desktop's built-in web search. That is the bundled `websearch` server in `managedMcpServers`, which runs searches in the desktop app regardless of provider.

If you prefer to have no web search, add `"WebSearch"` to `disabledBuiltinTools` in the gateway's Claude Desktop overlay. Choose one approach, because that entry blocks the built-in search tool as well.